How much of the URL Claude Code reports for a `404` from an HTTP Model Context Protocol (MCP) server depends on the installed version. No URL appeared before v2.1.191, when the error was the generic `Error POSTing to endpoint`. Origin and path both appeared from v2.1.191 up to, but not including, v2.1.219. The origin alone, such as `https://mcp.example.com`, appears from v2.1.219, in the text `MCP endpoint not found at <origin>. Check the URL in your MCP config.` On those newer versions, `claude mcp get <name>` supplies the full URL.